**To see all active workspaces in Python, should I set `limit` to something huge?**

There's no need. In the Anthropic Python SDK, `limit` on the Admin API workspace list is a page size, and iterating over the result fetches further pages automatically until none remain.

```python
import anthropic

client = anthropic.Anthropic()

for workspace in client.organization.workspaces.list(limit=10, include_archived=False):
    print(f"{workspace.id}: {workspace.name}")
```

With 35 non-archived workspaces, this loop prints all 35, ten per page. `include_archived=False` leaves archived workspaces out. The call needs Admin API credentials, such as an Admin API key in `ANTHROPIC_API_KEY`. The default workspace is absent from List Workspaces unless the request passes `include_default=true`.